Rosa builds dashboards for a logistics company and has connected Claude Code to an MCP server that renders charts. The server's tool hands each chart back as a picture. Whenever she wanted Claude to copy one into her reports folder with a shell command, she exported the picture by hand first, so that a file existed to work on.

Claude Code 2.1.283, released September 25, 2026, addressed this gap with an improvement to MCP tool results. Images returned by MCP tools were also saved to a file, so Bash, Read and other tools could open them. For Rosa, the chart has a saved copy that Bash can move and Read can open. She can confirm that her installation is 2.1.283 or later with this command:

```
claude --version
```